# Troubleshooting: first sign-in to Claude apps gateway on ECS Fargate

This entry applies to the example AWS layout (a sample for customer-managed infrastructure, not a supported production deployment) in which Claude apps gateway sits behind an internal Application Load Balancer (ALB) and Claude Code users sign in through an OpenID Connect identity provider. If sign-in doesn't work after deployment, check these four items.

**Is the ALB dual-stack?** The `/login` private-network check rejects public-range AAAA records, and an internal dual-stack ALB publishes exactly those. The load balancer should be created with `--scheme internal --type application --ip-address-type ipv4`.

**Are developers using the ALB's generated name?** On an internal ALB, the `*.elb.amazonaws.com` name does resolve to private addresses, but it can't carry your AWS Certificate Manager (ACM) certificate. Use a name of your own: alias it to the ALB in a Route 53 private hosted zone and put it in `gateway.yaml`.

```yaml
listen:
  host: 0.0.0.0
  port: 8080
  public_url: https://claude-gateway.internal.example.com
```

**Does the OAuth client list the callback?** Its authorized redirect URI must be updated to `<public_url>/oauth/callback` before anyone signs in. With the hostname above, that is `https://claude-gateway.internal.example.com/oauth/callback`.

**Was `public_url` edited without a redeploy?** On ECS, the build copies `gateway.yaml` into the image at `/etc/claude/gateway.yaml`, so a local edit doesn't reach running tasks. After changing `public_url`, rebuild the image, push it under a new tag, register a new task definition revision, and redeploy the service.